Jonas maintains an open-source library and is about to let Claude Code work on it in the cloud. One thought stops him: if build scripts run on that remote machine, is his GitHub login sitting there beside them?

In an Anthropic-hosted Claude Code cloud session, it isn't. The session runs in an isolated virtual machine (VM), and GitHub credentials never enter that VM. They are kept encrypted on Anthropic's servers.

The VM can still talk to GitHub because of how the traffic is routed. GitHub requests leave the VM and pass through an Anthropic proxy, and the proxy attaches the credentials on the server side.

This arrangement describes cloud sessions that Anthropic hosts. In those sessions, Jonas's GitHub credentials are added outside the machine where the shell commands and file edits take place.